**`text` means different things to `type`, `key` and `hold_key`**

`text` is an input of all three keyboard members of `computer_toolset_20260801`, the Claude API computer use toolset, and the member decides how to read it. `type` enters it literally at the current keyboard focus. `key` reads it as a key or a `+`-joined combination, such as `"Return"`, `"ctrl+s"` or `"alt+Tab"`, and presses it. `hold_key` reads it the same way and keeps it down.

```json
{
  "type": "tool_use",
  "id": "toolu_...",
  "name": "key",
  "toolset_name": "computer",
  "input": { "text": "alt+Tab" }
}
```